**Side by side: two ways to get status reports from a long-running Claude agent**

A person watching an agent make one tool call after another can be left with an empty screen. An application on the Claude API can address this with a conditional reminder or with a standing instruction.

| | Conditional reminder | Standing instruction |
|---|---|---|
| Where it goes | A turn-scoped system message, appended after the tool results | The system prompt |
| When it is sent | Only after several steps have shown the user nothing | As part of the system prompt |
| What it asks | A short update now | Regular updates |
| When to choose it | Turn-scoped system messages are available | Turn-scoped system messages aren't available |

A turn-scoped system message is an instruction that holds until the next user message. The application tracks how many steps in a row were silent and adds the message only when that count is high enough, so Claude hears it at the moment it is useful.

Anthropic's sample text reads: "The user hasn't heard from you in a while: say in a few words what you're doing, then continue." The first half of the request limits the update to a few words, and the last two words tell Claude to carry on with the task.

Anthropic measured the conditional reminder on Claude Opus 5.5. Among coding tasks, the proportion containing a long silent stretch dropped by about half, with no measurable difference in cost. That result describes the reminder on that model.

The progress updates that the counting relies on are in beta under the header `thinking-display-updates-2026-08-18`. The feature is eligible for zero data retention (ZDR), subject to restrictions that apply to Covered Models.